**Per-conversation counting as the test of a fix**

Per-conversation counting records, for each Claude API conversation, whether its reasoning broke and at which turn. It is the number that shows whether a preserved-thinking fix succeeded. Preserved thinking, found on models such as Claude Haiku 5.5 and Claude Mythos 5.1, keeps `thinking` blocks valid only while the earlier conversation is unchanged, and its unit of measure is the conversation that keeps its reasoning. The number of requests that pass is the wrong yardstick.